**What tools come with the Benevity plugin for Claude?**

*Question: I've set up a fair number of Claude plugins, and I like to know the tool list before adding one. My understanding is that Benevity ships just two, one to search and one to pull up details on an organization. Is that correct?*

That's correct. The Claude marketplace listing for Benevity, a plugin for finding and engaging with verified nonprofits, shows two tools:

- Benevity Nonprofit Search
- Benevity Get Nonprofit Details

As the names indicate, the first is for searching nonprofits and the second is for getting details about a nonprofit. The listing says that the plugin searches Benevity's database of more than 2.3 million verified nonprofits for trusted causes to donate to or volunteer with.